**`client.Beta.Sessions.Delete` and `Archive` in the Anthropic Go SDK**

`client.Beta.Sessions.Delete` calls DELETE /v1/sessions/{session_id} and returns `*anthropic.BetaManagedAgentsDeletedSession`. `client.Beta.Sessions.Archive` is a separate method that calls POST /v1/sessions/{session_id}/archive and returns `*anthropic.BetaManagedAgentsSession`. The two sit in the beta namespace of the Anthropic Go SDK, and each takes a context, a `sessionID` string and a `body` argument with its own params type.

```go
client.Beta.Sessions.Delete(ctx context.Context, sessionID string, body anthropic.BetaSessionDeleteParams) (*anthropic.BetaManagedAgentsDeletedSession, error)
client.Beta.Sessions.Archive(ctx context.Context, sessionID string, body anthropic.BetaSessionArchiveParams) (*anthropic.BetaManagedAgentsSession, error)
```